Oyelaran schedules a nightly cleanup agent for an online shop. One vague prompt kept it busy for far longer than planned, and he now kills the process with a timer, which loses any record of why it stopped.

The Claude Agent SDK has two limits for this, and both default to no limit. `max_turns` (`maxTurns` in TypeScript) sets the maximum number of turns, meaning passes through the loop. `max_budget_usd` (`maxBudgetUsd`) sets the estimated spend at which the loop stops. In Python they are fields on `ClaudeAgentOptions`. When a turn reaches either limit, the SDK returns a `ResultMessage` whose subtype names the cause:

```python
if isinstance(message, ResultMessage):
    if message.subtype == "error_max_turns":
        print("Stopped at the turn limit")
    elif message.subtype == "error_max_budget_usd":
        print("Stopped at the budget limit")
```

A single-shot `query()` raises after yielding an error result, so he wraps the loop in `try`.